Kwame is upgrading an MCP server written for version `2025-11-25`. It stores per-client state under an ID, pushes messages over a connection left open, and resumes dropped streams. He can't find these in the newer specification.

They belong to earlier forms of the Model Context Protocol (MCP) Streamable HTTP transport. Versions `2025-03-26` through `2025-11-25` had four mechanisms:

- Servers could assign a session with the `Mcp-Session-Id` header, terminated by HTTP DELETE.
- Clients could use HTTP GET to open a standalone Server-Sent Events (SSE) stream for server-initiated messages.
- Servers could send JSON-RPC requests on SSE streams.
- Streams could be resumed through `Last-Event-ID`.

Revision 2026-07-28 includes none of them. There, server-to-client interactions are embedded in results as input requests, and long-lived change notifications travel on the response stream of a `subscriptions/listen` request.